The trust policy on an agent's `execution_identity` role is one of the IAM settings required for Claude Managed Agents scheduled deployments (beta) on Claude Platform on AWS, where each run creates its session as that role. It must name the service principal `aws-external-anthropic.amazonaws.com` and allow that principal two calls: `sts:AssumeRole` and `sts:SetSourceIdentity`. Both actions are needed.